**Why does this `all(call.name == "wait" ...)` check use `all` and not `any`?** *Saw it in Python code for Claude's async tools and nearly changed it.*

With `any`, the loop would pause on a response that mixes `wait` with another tool call, and that would delay the other tool's first result. An async tool loop on the Claude Messages API holds a `wait` call (leaves it unanswered while background work runs) only when nothing else was called. For a mixed response, it answers every call right away. Anthropic's tutorial gets this by starting the hold limit at 0 and raising it only for responses that contain nothing except `wait` calls:

```python
limit = 0
if all(call.name == "wait" for call in calls):
    limit = MAX_WAIT_SECONDS  # 600
```

Late results that are already finished still go in the same message.